An industrial-control security trainer has just changed its model ID from `claude-mythos-5-1` to `claude-mythos-5-2`, and the lead developer asks what remains before the work counts as done. The display code currently takes the reply's text without checking why the model stopped.

That code is the first item. It should handle `stop_reason: "refusal"`, which marks a declined request, and read `stop_details.category` before touching the response content.

Three review tasks follow:

- Re-run the effort sweep, comparing the `effort` levels again on Claude Mythos 5.2.
- Re-baseline cost and latency. Claude Mythos 5.2 costs $8 USD per million input tokens and $40 USD per million output tokens, against $10 USD and $50 USD on Claude Mythos 5.1.
- Review the system prompts, skills and other instructions carried over, since they were designed for earlier models.